A computer science student finishing a group project has seen security warnings that say something is wrong without saying where. Before adding a scanner to her Claude Code setup, she wants to know what a report will tell her: what the problem is, how serious it is, and where to look.

Every finding from the Aikido Security plugin for Claude Code carries four pieces of information: its title, its severity, its location and its line numbers. The title names the issue. The severity indicates how serious it is, which helps her decide what to read first. The location and line numbers point to the code involved. If the plugin reports an exposed secret in a file she changed, she can go to the listed lines and show her teammates the spot.